# SSH sessions in Claude Desktop

Claude Desktop, Anthropic's desktop application, has a Code tab for working with Claude Code. One kind of session that the tab offers is the SSH session. An SSH session runs Claude Code on a remote machine that the user manages, meaning a computer that the user reaches over an SSH connection. Anthropic's changelog on claude.com announced that SSH sessions in the Code tab had become generally available.

An SSH session involves two machines. The user works in Claude Desktop and sets up the connection there. Claude Code itself runs on the remote machine. That remote machine can run any of three operating systems: Linux, macOS, or Windows.

The identity under which the work happens matters as much as its location. In an SSH session, Claude Code signs in to the remote machine as the user, and it runs its commands there as the user too. For this reason, Anthropic says that SSH sessions are meant for machines the user trusts.

Two conditions therefore describe a suitable remote machine, apart from its operating system. It is a machine that the user manages, and it is a machine that the user trusts. A Linux, macOS, or Windows computer that meets both conditions fits the use that Anthropic describes for SSH sessions in Claude Desktop.